**Getting the final answer and cost of a background workflow**

A Python program that launches a Claude Code dynamic workflow through the Agent SDK sees two results: one for the turn that starts the background script, and one for the final turn after the workflow completes. Code that stops at the first one has only the launch turn's result. To report the finished output and cost a single time, keep reading the `query()` stream to the end and retain the values from the latest `ResultMessage`, namely `result` and `total_cost_usd`.

```python
result, cost = None, None
async for msg in query(prompt=prompt, options=options):
    if isinstance(msg, ResultMessage):
        result, cost = msg.result, msg.total_cost_usd  # the latest one wins
```